**How Chat-only users got access to their organization's plugins**

A person with only Chat in a third-party (3P) deployment of Claude Desktop might want to view or manage the plugins their organization provides. The place for that is Customize, which opened those plugins to Chat-only users on 2026-09-02, matching the experience in Cowork. On the same date Chat began supporting the skills those organization-provided plugins carry. Both capabilities came with Claude Desktop v1.44121.4.